SEP-2085, a Model Context Protocol (MCP) proposal created on 2025-12-05 and now Final, established formal procedures in two areas. The first is succession, meaning the leadership transition that follows when a Lead Maintainer leaves the role. The second is amendment, meaning the requirements for proposing and approving changes to the governance structure itself. SEP-2085 specified each procedure as a new section of the MCP Governance document, one named Succession and the other named Amendment. The SEP records the design as accepted and does not reflect later changes.